"If the agent's scripts run on our box, where does the thinking happen?" A developer of a bus-timetable checker asks this after seeing commands execute on her server with no model installed there.

In a Claude Managed Agents self-hosted sandbox (beta), the job is split. Her server runs an environment worker, the process that claims queued sessions as work items. After claiming one, the worker downloads the agent's skills and the session's memory stores. Claude runs on Anthropic's side and requests tool calls; the worker executes each call locally and posts the result back.

The timetable rows that a command prints therefore leave her server: tool inputs and outputs flow to Managed Agents so that the model can read results and decide on its next step. Skills and memory stores also stay stored by Anthropic, and her sandbox holds a copy for the session.